A game studio's build engineer has several scripts that Claude Code runs automatically, and he wants a record of when each one fired without rewriting them. These scripts are hooks: shell commands triggered by session events, which receive JSON on stdin. Anthropic's December 2025 article on configuring Claude Code hooks offers an example bash script, `log-wrapper.sh`, that wraps the real command:

```bash
#!/bin/bash
LOG=~/.claude/hooks.log
INPUT=$(cat)

TOOL=$(echo "$INPUT" |
 jq -r '.tool_name // "n/a"')
EVENT=$(echo "$INPUT" | jq -r '.hook_event_name // "n/a"')

echo "=== $(date) | $EVENT | $TOOL ===" >> "$LOG"

echo "$INPUT" | "$1"
CODE=$?

echo "Exit: $CODE" >> "$LOG"
exit $CODE
```

`INPUT=$(cat)` captures stdin into a variable. The script then appends the timestamp, event name and tool name to `~/.claude/hooks.log`. Finally, `echo "$INPUT" | "$1"` pipes the same input to the actual tool, which is passed as the first argument.